Sending one question to Claude from Ruby involves a model, a token value and a user message. With the Anthropic Ruby SDK, the question is a hash with `role: "user"` and a `content` string, placed in the `messages` array. The model is selected through `Anthropic::Model::CLAUDE_OPUS_5_6`, and `max_tokens: 1000` completes the request. These keywords go to `client.messages.create`, the Messages API call, after `Anthropic::Client.new` has produced the client.

```ruby
client = Anthropic::Client.new
message = client.messages.create(
  model: Anthropic::Model::CLAUDE_OPUS_5_6,
  max_tokens: 1000,
  messages: [
    {role: "user", content: "List some renewable energy search terms."}
  ]
)
```